**Q:** I've written a program that feeds stream-json input into Claude Code, and on a big payload it died with an error mentioning "256M characters". What limit did I hit?

**A:** You hit the limit on how far stream-json input can run without a newline. Once that input carries on past 256M characters with no newline in it, Claude Code fails with this message:

```
Error: stream-json input carried over 256M characters with no newline
```

The condition in the message is the missing newline over that stretch of input. Check what your program writes: confirm that it emits newlines, and see whether one unbroken run of its output is longer than 256M characters.